**Everett Butler on Lindy and existing teams**

Everett Butler, Head of Marketing at the AI agent platform Lindy, spoke in Anthropic's case study about how customers see the product: "Our customers consistently tell us that Lindy doesn't replace team members—it makes existing teams more effective." He also credited the model behind the agents, for which Lindy implemented Claude Sonnet 3.5 as the default: "Claude has been pivotal in making our AI agents feel more human, more helpful, and more trustworthy."